**New to the Claude desktop app. Where do I tell Claude Code to stop asking so much, and why can't I click Auto?**

In the Code tab of the Claude desktop app, look at the row under the prompt box for the mode selector. That control sets the permission mode, meaning which actions Claude takes without asking first. If the prompt box's **+** menu shows a **Permission mode** entry, switch modes there.

Auto, in which a classifier model reviews actions in your place, has availability requirements. When it's grayed out or missing, check three things: the model, your Desktop version, and your organization's settings. These controls belong to the Code tab; Cowork has its own permission modes.